**Does `*.example.com:8443` work in `MCP_INSPECTOR_ALLOWED_HOSTS`?**

It does not, for two reasons: it has a wildcard and it has a port. `MCP_INSPECTOR_ALLOWED_HOSTS` lists the extra hostnames that the MCP Inspector's web backend accepts in the `Host` header, and the backend drops, with a warning, any entry containing a scheme, port, path, wildcard or whitespace.

To cover a domain and its subdomains, start the entry with a dot:

```bash
MCP_INSPECTOR_ALLOWED_HOSTS=.example.com mcp-inspector --web
```

`.example.com` admits `example.com` itself along with its subdomains. You can leave the port out without losing anything, because the port is not compared. A `Host` that matches neither your entries nor the always-accepted names, such as `localhost`, receives a `403`.